**Claude Tag got someone's role wrong. How do I fix it, and keep it fixed?**

So I asked @Claude about an account in our channel and it had Jordan's role wrong. Small thing, but I really don't want to be correcting it every week!

**Answer:** There are two steps. First, correct the detail in the thread, and Claude Tag revises its answer. Second, if the same mistake could come up again, ask Claude to remember the correction for the channel. That request uses channel memory, the feature through which Claude remembers something for that channel. You can do both in one message:

```
@Claude Jordan is the technical evaluator, not the buyer. Please update your answer and remember this for the channel.
```